The best fit for task budgets (Claude API beta, header `task-budgets-2026-03-13`) is an agentic workflow, where Claude makes several tool calls and decisions before it finalizes its output and waits for the next human response. A task budget is an advisory token total for that whole loop. Three needs point toward using one:

* Claude should regulate its own token spend on a long-horizon task.
* Each task has a predictable cost or latency ceiling to enforce.
* A model such as claude-opus-5-5 should summarize findings or report progress near the limit instead of being cut off mid-action.